`rbac_group_id` is a `filter[]` dimension on the Claude API's beta Get Artifact Activity endpoint (`GET /v1/organizations/analytics/artifacts`) that limits results to an RBAC (role-based access control) group. It accepts two value forms: the tagged id `rbac_group_...`, as emitted in responses and by the spend-limits API, or a bare group UUID. The filter uses time-of-usage attribution, matching users who held the group at any point during each covered UTC day.

```text
filter[]=rbac_group_id:rbac_group_...
```